**Q: I've got about 50,000 order rows and want an HTML dashboard from Claude's data plugin. Do I just drop all of them into the file and let JavaScript add things up?**

The build-dashboard skill, part of the data plugin in Anthropic's knowledge-work-plugins repository, advises against that. It recommends pre-aggregating, meaning you compute the summaries first and embed only those, rather than embedding raw rows and aggregating in the browser. Its illustration swaps a 50,000-row array for a small `CHART_DATA` object with 12 monthly revenue rows, 10 top-product rows and KPI totals:

```javascript
// DON'T: embed 50,000 raw rows
const RAW_DATA = [/* 50,000 rows */];

// DO: pre-aggregate before embedding
const CHART_DATA = {
    monthly_revenue: [
        { month: '2024-01', revenue: 150000, orders: 1200 },
        { month: '2024-02', revenue: 165000, orders: 1350 },
        // ... 12 rows instead of 50,000
    ],
    top_products: [
        { product: 'Widget A', revenue: 45000 },
        // ... 10 rows
    ],
    kpis: {
        total_revenue: 1980000,
        total_orders: 15600,
        avg_order_value: 127,
    }
};
```